Two teammates at an engineering firm both use Claude Opus and have opposite experiences. Nadia writes meeting recaps and short specs, and Opus handles all of it with ease. Omar's hardest project, a sprawling system migration plan, keeps falling short.

Each has a different next step. When Opus easily handles everything a user gives it, Sonnet may also be a great fit, so Nadia can try Sonnet on her usual work. Omar first raises effort, the setting that makes Claude think longer and check more of its work. If his hardest projects still fall short after raising effort on Opus, he tries the same task on Fable and compares the results. Both switches happen in the model menu next to the send button. How Omar gets Fable depends on his plan; on some plans it runs on usage credits.